Getting steady cache hits from requests that use Agent Skills on the Claude API depends on sending a consistent list, order included. Skills are rendered into the system prompt in a fixed order, so the same list yields the same cacheable prefix. If one request carries `[xlsx]` and the next adds PowerPoint to make `[xlsx, pptx]`, the prefix differs and the second request misses. With prompt caching in use, treat any edit to `skills` in the `container` parameter as a cache break.